The Meeting SDK Electron runbook of the partner-built Zoom plugin, kept in Anthropic's knowledge-work-plugins repository, has a fifth step called "Confirm Cleanup + Upgrade Posture." It asks that the app leave the meeting and release SDK resources cleanly, and that listeners and subscriptions be removed during component or app teardown. On the upgrade side, it says to re-check quarterly version enforcement windows before release updates.